**Q: Am I right that MCP tools added to the assistant-ui Managed Agents quickstart would go through the same Allow/Deny prompt as the shell commands, without me building anything new?**

Yes. The assistant-ui × Claude Managed Agents quickstart (anthropics/claude-quickstarts, `managed-agents/assistant-ui`) already has an approval gate, the Allow/Deny control that lets you approve each shell command inline before it runs. Its suggested MCP connector extension consists of adding an `mcp_servers` entry plus an `mcp_toolset`. Because MCP tools default to `always_ask`, they trigger that same approval gate with no extra work. The project says to take the exact shapes of those fields from the `/claude-api` skill's `shared/managed-agents-*.md` docs.